To see what a workspace setting was just before an edit and what it became just after, read the `updates` array on the activity that Anthropic's Compliance API records for the edit. Each entry pairs the strings `previous_value` and `current_value` with a `type` that identifies the changed field. The array is optional, so a reader should not assume it is present. The edited workspace is identified by its tagged ID in `workspace_id`. In results from `GET /v1/compliance/activities`, this activity has the type `platform_workspace_updated`.